Getting from a request to a concise, data-driven team report that takes 30–60 seconds to read involves four steps. Claude first confirms the team name and the time period, then collects information through tools or by asking the user, then writes a draft in the strict format, and finally reviews it. This clarify, gather, draft, review sequence is the workflow for 3P (Progress, Plans, Problems) updates in the internal-comms skill of anthropics/skills.